**Create Federation Rule endpoint (Claude API)**

`POST /v1/organizations/federation_rules` is the Claude API's Create Federation Rule endpoint. A successful call creates a federation rule, an authorization rule that binds an external OIDC identity to Anthropic, and your organization owns it. The caller must present an OAuth access token that carries the `org:admin` scope. Such a token comes either from a workload identity federation rule or from this command:

```bash
ant auth login --scope org:admin
```

Admin API keys are not accepted on this endpoint.